**Archiving doesn't start a countdown**

An operator who archives finished work on a self-hosted Claude Managed Agents server might expect it to be cleaned up after some time. No such cleanup happens, because the server has no age-based deletion for sessions, archived or otherwise. The stored history keeps its place in your database for as long as the session does. What removes the two is a session delete that you perform.